**A coworker shared a skill with me on Claude Enterprise and it was already on. I thought shared stuff always started off?**

Not always. On a Claude Enterprise plan, a skill shared on its own can arrive turned on for a person the sharer names, even where the sharer's list shows that skill as a plugin. Two things must be true: security scanning is on for your organization, and the skill's scan passed with no warning. In that case the notice you get says that the skill is on, and you can turn it off. On a Team plan, by contrast, anything shared stays off until the recipient turns it on.